**`aws sso login` and `AWS_PROFILE` in Claude Code on Amazon Bedrock**

`aws sso login` signs you in to an existing AWS SSO profile through IAM Identity Center, and `AWS_PROFILE` names the profile that Claude Code should use for Amazon Bedrock. Both steps are needed: sign in, then set the variable. Substitute your own profile's name for `your-profile-name` in each line. In Bash or Zsh:

```bash
aws sso login --profile=your-profile-name

export AWS_PROFILE=your-profile-name
```